Scrolling through merged pull requests, repository maintainer Aiko notices approving reviews from two different bot accounts and wants to know why they differ before she explains it to her team.

Both come from Claude Approvals, the GitHub pull request check in public beta for Team and Enterprise plans as part of Claude Ship. A repository's approval policy can let Claude post an approving review, and the account that posts it depends on the situation:

- In github.com repositories where the Claude GitHub App reports the check, the review comes from `claude[bot]`.
- On a pull request that `claude[bot]` opened, the review comes from `claude-approvals[bot]`, once the Claude Approvals GitHub App has been added.

If Aiko wants approving reviews on pull requests that `claude[bot]` opens in another repository, the Claude Approvals GitHub App has to be added first.